# Three jobs for the `role: "system"` message on Claude Fable 5.2

A mid-conversation system message is an entry with `role: "system"` that is added to the Messages API `messages` array after a conversation has begun. It alters nothing that came earlier, and on Claude Fable 5.2 that property makes it the answer to three separate migration problems. Support varies by platform, so confirm availability for yours.

The first job is changing instructions or tools. Claude Fable 5.2 and Claude Mythos 5.2 invalidate `thinking` blocks when earlier turns are edited, so history should be append-only. On Claude Fable 5.2, an application fixes `system` and `tools` when the session opens, leaves context trimming to the server, and expresses any later change as an appended system message.

The second job is requiring a tool call. Claude Fable 5.2 runs with `tool_choice` set to `{type: "auto"}` in place of a forced choice, and a request to use a tool normally sits in the `user` turn. When the application cannot proceed without the call, the instruction moves to a system message.

The third job is adjusting effort, the parameter that sets how deeply the model thinks. Per-message effort, a beta feature with its own list of supported platforms, carries the new level in a system message and keeps prompt cache hits. Code that varies `output_config.effort` from one request to the next should adopt it where it can.

Preserved cache hits have a price attached. Reading from the prompt cache costs $0.20 USD per million tokens on Claude Fable 5.2 and Claude Mythos 5.2. On Claude Fable 5 and Claude Mythos 5 the same read costs $1 USD per million tokens.